**Avoiding dropped frames when capturing raw Zoom video on Windows**

Frames may be lost when an app converts video to RGB, encodes it as H.264 or saves it to disk at the moment each frame arrives. The remedy described in the Zoom plugin's raw video capture guide (anthropics/knowledge-work-plugins) is to queue the frame and let another thread do that heavy work. The place this matters is the Zoom Windows Meeting SDK's frame callback, `onRawDataFrameReceived`, which receives a `YUVRawDataI420*` holding the raw YUV420 frame and should finish fast:

```cpp
void onRawDataFrameReceived(YUVRawDataI420* data) {
    frameQueue.push(data);  // Process in separate thread
}
```